A coding agent has a planning mode and an editing mode. When the user approves a plan, the agent should gain a file-writing tool, and it should lose that tool again when planning resumes. Today the developer rebuilds `tools` at each switch, which invalidates the entire prompt cache of a long session.

Mid-conversation tool changes, a beta feature of the Claude API, let an application add and remove tools between turns while the cached prompt prefix survives. The application leaves `tools[]` as it is and appends a system message to `messages[]` containing a `tool_addition` or `tool_removal` block.

The feature is meant for control: the application decides that the tool set has changed, as in this mode switch, and says so explicitly. Requests carry the beta header `inline-tools-2026-09-15` or `mid-conversation-tool-changes-2026-07-01` and use a supported model, such as Claude Opus 5.5. Claude Sonnet 5 does not support it.